The token path in the Zoom plugin's Android Video SDK architecture is a chain of four parts. It begins at the Session ViewModel / Controller, the app component that the Android UI layer calls. The controller contacts a Token API, the Token API passes to a server-side JWT signer, and the signer uses the Video SDK app credentials. The Zoom plugin is a partner-built Claude plugin in Anthropic's knowledge-work-plugins GitHub repository, and this chain belongs to its Video SDK skill.